https://platform.claude.com/docs/en/about-claude/pricing is the address of the Pricing page, the complete Claude price list. It includes the rates for prompt caching and the discounts for batch requests. These figures matter alongside base prices. On Claude Fable 5.1, for example, base input costs $10 per million tokens (MTok), a 5-minute cache write costs $12.50 / MTok, a 1-hour cache write costs $20 / MTok, and the Batch API takes 50% off input and output.